When the team listed on paper and the team that shows up in incident threads disagreed, the fictional web shop's Interview phase sided with the responders. Card declines are the illustration: @risk-eng, seen answering in threads, won ownership over @payments-core, the name given in CODEOWNERS. The outcome was recorded in a table assigning an owner to every failure class, the routing tree of the example ONCALL.md in Anthropic's oncall-kit.